**Two variants of on-demand compaction**

"Compaction that keeps recent turns" and "compaction in the background" are two variants of on-demand compaction, the Claude Messages API beta (header `compact-2026-09-04`) in which an application requests a conversation summary with the `compaction` parameter. The first keeps the last turns word for word. The second lets the conversation continue while the summary is being written. An application can combine the two. If it sends thinking blocks back and uses either variant, the guidance on compaction and preserved thinking also applies.